The Step 4 file of the clinical-trial-protocol skill in anthropics/healthcare, `references/04-protocol-operations.md`, covers protocol operations and statistics. It tells Claude to draw on the sample size calculation results throughout Section 9, Statistical Considerations, which runs to about 600 lines. Those results are kept in this waypoint file:

```
waypoints/02_sample_size_calculation.json
```

For Section 9.2, Sample Size Determination, the instruction is stricter: Claude uses the exact values from that file.